**My tools compute numbers and build small records. What conversion does each SDK expect before the Claude tool runner sends those back?**

Encode them as a string first. With the beta tool runner, a returned string becomes a single text content block, and a number or JSON object has to be turned into text before your tool returns it.

```java
BetaToolResultBlockParam.Content.ofString(String.valueOf(input.a + input.b))
```

```php
(string) ($input['a'] + $input['b'])
json_encode(['temperature' => '20°C', 'condition' => 'Sunny'])
```

```ruby
(input.a + input.b).to_s
JSON.generate({temperature: "20°C", condition: "Sunny"})
```

Java adds a wrapping step, since its function returns a `BetaToolResultBlockParam.Content`. PHP uses a string cast or `json_encode`, and Ruby uses `.to_s` or `JSON.generate`. Depending on the SDK's tool signature, a tool can also return text, image or document content blocks.